**My agent launched a dev server from the shell, then Claude restarted the bash tool session. What carries over into the new one?**

None of the shell state does. A restarted session of the Claude API bash tool starts clean: the working directory, the environment variables and any running processes from the old session are gone. That covers your dev server, any variable exported earlier, and the directory that a previous `cd` moved into.

The restart occurs when Claude sends `{"restart": true}` and your application responds by killing the shell process and starting another. If the task still depends on the server or those settings, new commands have to set them up again in the fresh session.